**Q: So each join key in the claude-for-manufacturing dataset is really two columns? I keep seeing `_verbatim` twins.**

Yes. In the consolidated dataset from the `data-consolidate` skill, every join key is a pair: the key column and a `_verbatim` column. The contract requires each pair on particular tabs:

- `part_number`: any tab keyed by part, including `inventory`
- `production_wo`: production tabs
- `sales_order`: sales tabs
- `lot_number`: lot and inspection tabs
- `asset_id`: asset, downtime and maintenance tabs
- `supplier_id`: `purchase_orders`

The contract's worked example shows the two halves differing on a normalized row, where `production_wo` is `WO-88202` and `production_wo_verbatim` is `wo 88202`, while `part_number` is `PN-4471-B` and `part_number_verbatim` is `4471B`.